A product manager jots reminders in a separate text file while working in Claude Code, and would prefer a small list she can add to and clear without switching windows. A mod, a plugin whose JavaScript draws its own interface, can draw a field above a list in a pane:

```javascript
let notes = []

on('ui.render', { component: 'Pane' }, async ($, e, next) => {
  if (e.requestId !== 'notes') return next(e)
  const { Box, Text, Button, Input } = $.ui.resolve(e)
  const redraw = () => $.ui.invalidate('ui.render')

  return Box({
    flexDirection: 'column',
    children: [
      Input({
        key: 'new-note',
        label: 'Note',
        value: '',
        onSubmit: async (value) => {
          if (!value.trim()) return
          notes = [...notes, value.trim()]
          redraw()
          await $.store.set('notes', notes)
        },
      }),
      ...notes.map((note, i) =>
        Box({
          flexDirection: 'row',
          columnGap: 1,
          children: [
            Button({
              key: 'delete-' + i,
              label: 'x',
              plain: true,
              onPress: async () => {
                notes = notes.filter((_, j) => j !== i)
                redraw()
                await $.store.set('notes', notes)
              },
            }),
            Text({ children: [note] }),
          ],
        }),
      ),
    ],
  })
})
```

The hook passes other panes on with `next(e)`, and a command opens this one with `$.ui.open({ id: 'notes' })`. Each row's button has its own `key`. Both callbacks change the list, redraw, and save. This code doesn't load saved notes; to restore them in the next local session, read them in a `session.start` hook.